A freelance translator keeps her agency work in Outlook and her direct clients in Gmail. She already uses Claude every day and wants to know whether something in the Claude marketplace can help with both mail and scheduling.

Superhuman Mail is a plugin listed there, at claude.com/marketplace/plugins/superhuman-mail. Its listing describes it as "The best email & calendar assistant for Gmail & Outlook." That phrase is the listing's own description of the product, and it names both of the mail services that she depends on. The listing also says the plugin supports workflows across Gmail, Outlook and Google Calendar, and that it can manage multiple Gmail and Outlook accounts. To get it, she opens the listing page and uses its "Add to Claude" link, which opens in a new tab.